April 10, 2026 is the date on a one-line update that Anthropic placed in its article about Claude for Excel and Claude for PowerPoint. That line named two plans, Team and Enterprise, and said a beta had become available on them. The beta concerned a third Microsoft application beyond spreadsheets and slides: it was Claude for Word.